On a shared lab workstation, Ingrid follows a colleague's tip and types `/model opusplan[1m]` in Claude Code. It comes back with the `Model '...' not found` error, even though the identical command works on the colleague's laptop.

The workstation runs an older release. Before v2.1.265, Claude Code's `/model` command rejected the `opusplan[1m]` alias spelling with this error, so her typing wasn't at fault.

On those versions she has a few ways forward. She can update Claude Code by running `claude update` in her shell. If the workstation has to stay on its current version, she can avoid `/model` and set the model in settings, or pass it at launch with the `--model` flag:

```bash
claude --model "opusplan[1m]"
```